**Q: Seeing `refused_host` on Claude Desktop EDR install failures. Where do I look?**

Look at your device management settings and at the location of the EDR (endpoint detection and response) package. An `edr_outcome_kind` of `refused_host` means Claude Desktop, or its Windows VM service, declined the install, and the script never ran. Common values of `edr_outcome_reason` for this kind are `not_machine_managed`, `config_invalid`, `vendor_not_named`, `path_unresolvable`, `path_unreadable`, `path_bad_size` and `flag_state_unknown`. The last one means the app couldn't recently check Anthropic's switch for the integration; it doesn't occur in a fully third-party deployment, where that switch doesn't exist.